Rereading an earlier exchange while an agent keeps working is possible in a terminal attached to a Claude Managed Agents session, because live following pauses as soon as the reader scrolls up. In the `ant` CLI's `ant beta:sessions connect` view, movement through the transcript is on PgUp and PgDn, and the key that brings live following back is End.